REVIEW.md in the anthropics/anthropic-sdk-java repository includes a rule on unknown values. It lists as Important "Code that fails on an enum member, union variant or field this version does not know". A reviewer of the Anthropic SDK for Java therefore reports such code in the same way as a functional bug, whichever of the three kinds of unfamiliar value causes the failure.